# How to add a tool to a Python application built on the Claude API

This procedure applies once the core tool-handling code exists. In the Claude Academy course "Building with the Claude API", that core consists of two Python functions: `run_conversation`, the conversation loop that sends messages to Claude through the course's `chat` helper, and `run_tool`, the router that executes whichever tool Claude requests.

**Step 1. Implement the function.** Write the Python function that does the work, for example `set_reminder`.

**Step 2. Define the schema.** The schema, such as `set_reminder_schema`, is the definition that tells Claude about the tool.

**Step 3. Add the schema to the tools list in `run_conversation`.** All available tools go into one list on the same request:

```python
response = chat(messages, tools=[
    get_current_datetime_schema,
    add_duration_to_datetime_schema,
    set_reminder_schema
])
```

**Step 4. Add a case to `run_tool`.** Each tool gets its own `if` or `elif` branch. The branch matches on the tool name, unpacks the input into keyword arguments with `**`, and returns what the function produces:

```python
def run_tool(tool_name, tool_input):
    if tool_name == "get_current_datetime":
        return get_current_datetime(**tool_input)
    elif tool_name == "add_duration_to_datetime":
        return add_duration_to_datetime(**tool_input)
    elif tool_name == "set_reminder":
        return set_reminder(**tool_input)
```

The first two steps create new code, and the last two make small additions to existing code: one list entry and one branch. The conversation flow and the tool-handling logic stay as they are, so a fourth or fifth tool follows the same four steps without any restructuring.